**Q: Our old agent harness pasted a tab summary at the end of each tool reply. Keep doing that here?**

Drop it. The browser use tool (`browser_toolset_20260801`) in the Claude API produces that summary itself, as the Tab Context footer. When a result has both text and a `browser_state` block (your structured tab inventory), the API builds the footer and adds it after your text, with a blank line between. Claude gets the current tabs without spending a `list_tabs` call, and your application must not write the footer manually.

Repetition is handled for you as well. The API deduplicates the footer and won't render tab state that matches what it rendered earlier, so attaching the block liberally costs nothing. `zoom` results never get the footer.